**Questions developers ask before turning on client-side fallback**

*What exactly gets installed?* Client-side fallback for Claude is a piece of SDK middleware. Middleware is code that runs before the SDK sends a request and again after the response comes back. The fallback middleware resends a refused request to the next model on a list that you supply. In the Python SDK, you attach it when you build the client:

```python
from anthropic import Anthropic, BetaRefusalFallbackMiddleware

client = Anthropic(
    middleware=[BetaRefusalFallbackMiddleware([{"model": "claude-opus-4-8"}])],
)
```

*Is it generally available?* No. The feature is in beta and covers select models. The middleware handles calls to the SDK's beta Messages methods, such as `client.beta.messages.create` in Python.

*Will it rescue a refused turn in Managed Agents?* It won't. The Messages API is the only API that supports client-side fallback, so an application built on Managed Agents has to handle a refused turn another way.

*Whose prices do I pay after a handover?* You pay the fallback model's. A retry is its own request, so with the client above, a retry that goes to `claude-opus-4-8` is charged at that model's rates. The refused request is also billed in some cases, so don't assume that the first attempt was free. The middleware does redeem fallback credit for you, which keeps a cached conversation from being billed as a second cache write.

*My app uses Resumable Messages. Can I keep it?* You can't use both together. The middleware is incompatible with `resumption` turned on, and it's also incompatible with the automatic resume in the SDK helpers. Check for both forms before you add the middleware.